`removal_started` is a field in the Admin API `status` object of an Amazon S3 customer-owned storage bucket, your own bucket used with Enterprise Frontier Safeguards (beta). It comes with the `draining` status, which means no workspace uses the bucket now but at least one did before. The value is `true` once a delete has begun, and from then the Claude Console shows the bucket as **Deleting**.